`disableMobileSimulatorTools` is a Boolean key in `managed-settings.json` for the Claude Code desktop app:

```json
{
  "disableMobileSimulatorTools": true
}
```

Only the JSON Boolean `true` takes effect, and it makes the app block Claude's tools for the iOS Simulator pane. The key is unset by default. Whether it is unset or `false`, Claude's simulator tools follow each person's settings toggle in the desktop app, unless another organization setting turns them off.